**Claude asked for `get_weather` but left out `location`, which my schema requires. Can it get a second try?**

Yes, if your code tells it what went wrong. When you detect an invalid tool call on the Claude Messages API, answer it with a `tool_result` block that states the error and has `"is_error": true`. Claude can then attempt the call again with corrections.

```json
{
  "role": "user",
  "content": [
    {
      "type": "tool_result",
      "tool_use_id": "toolu_01A09q90qw90lq917835lq9",
      "content": "Missing required parameter: location",
      "is_error": true
    }
  ]
}
```

The wording in `content` is yours to choose. Send this `user` message in a new request, after an `assistant` message holding the response's `content` unchanged.